Marcus builds internal tooling at a design agency. The tools he wants in his Claude Code plugin run on a remote host, so nothing should be launched on anyone's laptop, and the host expects a client identifier with each connection.

An SSE (Server-Sent Events) Model Context Protocol (MCP) server fits: a hosted server reached over HTTP, with server-sent events for streaming. The plugin-dev mcp-integration reference configures it with `type` and `url`:

```json
{
  "hosted-service": {
    "type": "sse",
    "url": "https://mcp.example.com/sse"
  }
}
```

An optional `headers` object in the same entry adds custom headers. Marcus can send his identifier with `"X-Client-ID": "${CLIENT_ID}"`. If the host authenticated with a token, he would use `"Authorization": "Bearer ${API_TOKEN}"` there.